A university's endpoint administrator, Priya, doesn't want to shut phones out entirely. She wants staff with iPhones to reach the institution's AI workspace through one managed app and through no other mobile app. The university has a Claude Enterprise plan.

The option that fits is Block unmanaged apps, one of three choices in the Mobile app restriction menu of Claude's Organization settings. With it selected, only Claude for Intune is allowed to reach the organization among the Claude mobile apps.

Two conditions come with it. Claude for Intune is for iOS, and it applies on Enterprise plans that have set it up. Priya should therefore confirm that the university has set up Claude for Intune, then have an Owner choose Block unmanaged apps. Members can still use Claude on the web, including in a phone's browser.